**I expected Claude's reply in Python to be a plain string, but `message.content` isn't one. How do I get just the text from a regular, non-async call?**

In the Anthropic Python SDK, `message.content` holds content blocks, each with a `type`. Loop over them and read `block.text` from the blocks whose type is `"text"`. The complete synchronous flow creates an `Anthropic` client and calls `client.messages.create` with `max_tokens`, `messages` and `model`:

```python
from anthropic import Anthropic

client = Anthropic()

message = client.messages.create(
    max_tokens=1024,
    messages=[{"role": "user", "content": "Suggest a name for a bakery."}],
    model="claude-opus-5-6",
)

for block in message.content:
    if block.type == "text":
        print(block.text)
```

`Anthropic()` needs no arguments here because it takes the API key from the `ANTHROPIC_API_KEY` environment variable by default.